**CrowdSec plugin (Claude marketplace)**

CrowdSec is a plugin listed in the Claude marketplace. It is an operational skill with four kinds of work in scope: installing, configuring, operating and debugging CrowdSec. The marketplace listing describes it as "an operational skill that turns Claude into a hands-on CrowdSec operator." The software that the skill works on is the CrowdSec Security Engine, and the plugin carries the same name as that product.